**Do I need to build a JSON tool definition for my desktop driver before calling Claude, or is there a shorter route in Python?**

Pass the driver instance itself in `tools`. With the beta computer toolset in the Claude Python SDK, open the driver as a context manager and let the tool runner drive the loop. Below, `MyDesktop` is your `BetaAbstractComputerToolset20260801` subclass, `display` is your desktop wrapper, and `ask_user()` is your function that asks a person. Because this driver implements `type` and `key` and leaves them on, `confirm` is required.

```python
from anthropic import Anthropic

client = Anthropic()
with MyDesktop(
    display,
    confirm=lambda context: ask_user(f'Allow the "{context.member}" tool?'),
) as desktop:
    runner = client.beta.messages.tool_runner(
        model="claude-opus-5-6",
        max_tokens=1024,
        tools=[desktop],
        messages=[
            {"role": "user", "content": "Open the text editor and type a greeting."}
        ],
    )
    for message in runner:
        print(message)
```

Iterate over `runner` inside the `with` block, while the driver is open.